**What should I ask Claude to send back when it classifies a support ticket? Just the label?**

Ask for two things, in order: a one-sentence summary of the request inside `<summary>` tags, then the classification label (the intent) inside `<intent>` tags. The prompt also has to contain the text of the support request. The desired output looks like this:

```
<summary>The user seeks information in order to leave positive feedback.</summary>
<intent>Support, Feedback, Complaint</intent>
```

A ticket routing prompt for the Claude API can end with a reminder about order and scope:

```
Remember to always include your one-sentence summary before your intent output. The summary should be enclosed in <summary> tags and the intent in <intent> tags. Return only the summary and the intent.
```